Model choice for a dream in Claude Managed Agents determines which model runs the dreaming pipeline, the process that reorganizes a memory store from past sessions. Dreams are a research preview on the Claude API and accept only these models:

- Fable: `claude-fable-5-2`, `claude-fable-5-1`, `claude-fable-5`
- Opus: `claude-opus-5-6`, `claude-opus-5-5`, `claude-opus-5`, `claude-opus-4-8`, `claude-opus-4-7`
- Sonnet: `claude-sonnet-5-6`, `claude-sonnet-5-5`, `claude-sonnet-5`, `claude-sonnet-4-6`
- Haiku: `claude-haiku-5-5`